# Design note: which MCP 2026-07-28 values may drive client logic

This note covers a client for the Model Context Protocol (MCP), specification version 2026-07-28, and sorts three values by how the client's code should treat them.

```ts
type Role = "user" | "assistant";
type ResultType = "complete" | "input_required" | string;
```

**`Role` is a closed set.** It stands for the sender or recipient of messages and data in a conversation, and only `"user"` and `"assistant"` are defined. Two branches cover it.

**`ResultType` is an open set that guides parsing.** It exists so that the client can determine how to parse a response. With `"complete"`, the request finished successfully and the final content is in the result. With `"input_required"`, the request needs additional input: the result contains an `InputRequiredResult` object that instructs the client on providing it, and the original request is retried afterwards. Because the union ends in `string`, our client keeps a fallback branch for other values.

**`serverInfo` is informational.** A result's `_meta` metadata field can contain `"io.modelcontextprotocol/serverInfo"`, an `Implementation` object that identifies the server software behind the response. Its `name` and `version` are required and its other fields are optional. Servers SHOULD send it on every response unless specifically configured otherwise, so it will sometimes be missing.

The server reports this value about itself and the protocol does not verify it. Clients SHOULD NOT use it to change their behavior and SHOULD NOT rely on it for security decisions. Its intended uses are display, logging and debugging.

**Decision.** The client branches on `Role` and `resultType`. It writes `serverInfo` to the debug log and shows it in the connection panel, and no allowlist or per-server workaround reads it.